Historical Financials is Tab 2 in the Excel workbook defined by datapack-builder, a skill in Anthropic's Investment Banking plugin. It is the income statement tab and gives the complete profit and loss history. The contents run from revenue by segment or product line, through cost of goods sold or cost of revenue, to gross profit and gross margin %. Detailed operating expenses follow: S&M (sales and marketing), R&D (research and development) and G&A (general and administrative). The tab then shows EBITDA and Adjusted EBITDA, below-the-line items (D&A, interest, taxes) and net income.